**How do I spot a GitHub organization being connected or removed?**

*We link a few GitHub orgs to our Claude organization and I lose track of when that list changes. Which entry in the activity feed covers it?*

Match the `vcs_connections` type, where VCS stands for version control system. Anthropic's Compliance API (`GET /v1/compliance/activities`) returns it in the `updates` array of a `ClaudeOrganizationSettingsUpdated` activity. Its `current_value` and `previous_value` are optional arrays of connection objects, or null.

Each connection has a `type` naming the provider, for which `"github"` is the only listed value, and an `org_name` string. The string `org_id` and the string map `metadata` are optional and nullable.

```json
{
  "type": "vcs_connections",
  "current_value": [{ "type": "github", "org_name": "example-org" }],
  "previous_value": []
}
```

Compare the two arrays to see which connections were added or removed.